# Troubleshooting: a background subagent vanished from the Claude Code panel

Claude Code lists background subagents in a panel below the prompt input, and the `/tasks` command shows them in a task list. Entries in both places clear on their own.

**The row disappeared the moment the subagent ended.** That means it finished successfully, because successful rows are removed at once. For the next 30 seconds the footer reads `/tasks to see subagents`, except in screen reader mode, where the hint isn't shown. Within that window, run `/tasks` and press `Enter` on the subagent to read its transcript.

**The row is still there although the subagent has ended.** A subagent that failed, or that you stopped, keeps its row for 30 seconds. Select the row and press `x` to dismiss it earlier.

**The subagent isn't in `/tasks`.** A completed background subagent remains in that list for 30 seconds, or longer if you messaged it. It is marked done and sorted beneath work that is still running, so look toward the bottom. If you had its detail view open, that view stays open when it finishes. Failed and stopped subagents drop out of the list.

**You need the transcript after the entry is gone.** On Claude Code v2.1.319 or later, some transcripts can be reopened, though not all:

1. Run `/tasks` in the terminal.
2. If a detail view appears, press the key it labels `go back`.
3. Open the **Earlier in this session** row.
4. Press `Enter` on the subagent.